**Where the tools go when creating a Go runner**

*Question:* I figured my tools would be listed alongside the model and messages in one big request struct. Is that how the Go tool runner wants them?

*Answer:* It keeps them apart. In the Anthropic Go SDK, the beta `client.Beta.Messages.NewToolRunner` has two arguments. The first is a `[]anthropic.BetaTool` slice with your tools, and the second is an `anthropic.BetaToolRunnerParams` carrying the message parameters.

```go
runner := client.Beta.Messages.NewToolRunner(
    []anthropic.BetaTool{weatherTool},
    anthropic.BetaToolRunnerParams{
        BetaMessageNewParams: anthropic.BetaMessageNewParams{
            Model:     "claude-opus-5-6",
            MaxTokens: 16000,
            Messages: []anthropic.BetaMessageParam{
                anthropic.NewBetaUserMessage(anthropic.NewBetaTextBlock("What's the weather in Paris?")),
            },
        },
        MaxIterations: 5,
    },
)
```

A single tool still travels in a slice, as `weatherTool` does here. It was created earlier with `toolrunner.NewBetaToolFromJSONSchema`.